**Restricting where an agent's web tools can go in Claude Managed Agents**

An agent in Claude Managed Agents (beta header `managed-agents-2026-04-01`) gets its built-in tools from the agent toolset, an entry of type `agent_toolset_20260401` in the agent's `tools` list. The toolset has a `configs` array with per-tool settings. Two of those entries, `web_search` and `web_fetch`, can carry a domain list that decides which sites the tool may reach.

An entry takes one of two lists. With `allowed_domains`, the tool reaches the named hosts and nothing else. With `blocked_domains`, the named hosts are off limits to the tool. SDKs spell the fields according to their language: Java and PHP use `allowedDomains` and `blockedDomains`, while C# and Go use `AllowedDomains` and `BlockedDomains`. The array itself is `Configs` in C# and Go.

The lists belong to individual tools. Since `web_search` has its own list and `web_fetch` has another, an agent can search within a short allowlist while fetching under a blocklist.

Developers coming from the Messages API will recognize the field names, but the placement differs. In the Messages API, `allowed_domains` or `blocked_domains` goes on the `web_search` or `web_fetch` tool in the request. In Managed Agents, the same fields go on the agent toolset, and a list may contain no more than 64 domains.